Noor, a food writer who only uses her own laptop and phone, opens Claude's list of logins and finds an entry for a computer she doesn't own, in a country she has never visited.

The recommended response in Claude has two parts. First, terminate the session right away: in Settings > Account, under Active sessions ("Where you're logged in" in the updated Settings layout), click the three-dot menu (⋮) beside the strange entry, select "Log out," and confirm in the modal. That device must then log in again to reach her Claude account, except in Claude Code, which remote termination doesn't log out. Second, consider changing her password. The same advice applies to either warning sign alone, whether an unrecognized location or a device she doesn't use.